**Q: If I write a hard limit into a skill's rules list in the single agent loop kit, is that list what actually stops the agent from crossing it?**

It isn't meant to be. In the skill template of Anthropic's single agent loop kit (anthropics/single-agent-loop-kit), hard limits are enforced in the tools the agent calls. They still appear in the skill's "Rules and why" section, but for a different purpose: so the agent can explain an outcome to the user. Every rule listed in that section is paired with its reason. The template's placeholder reads:

```markdown
## Rules and why

- A rule, and the reason for it. Hard limits are enforced in the tools. They are listed
  here so the agent can explain an outcome to the user.
```